**From route `tickets` to the address an Owner enters**

Suppose a ticketing MCP server answers at `/mcp`, and its route on a Claude Enterprise MCP tunnel is named `tickets`. The tunnel's page lists the domain `abc123.tunnel.anthropic.com`. Joining those three values in the order name, domain, path gives:

```
https://tickets.abc123.tunnel.anthropic.com/mcp
```

That string is the custom connector URL. A second server routed as `docs` with the same path would use `https://docs.abc123.tunnel.anthropic.com/mcp` in a separate connector, since the rule is one custom connector per MCP server.